**Q: What text actually lands on my clipboard when I press Plug in the tres-recon-gaps dashboard, and do I have to add context before pasting?**

You get a single line that needs no additions. The "↳ Plug" button in the dashboard of the tres-recon-gaps skill (TRES Finance plugin for Claude Code) copies a prompt asking Claude for a one-time plug of the reconciliation gap, following this template:

```
Please plug the reconciliation gap for wallet "<name>" (<short-address>), asset <symbol> on <platform>. Direction: <INFLOW/OUTFLOW>, amount: <amount> (<$fiat>).
```

It names the wallet and its short address, the asset symbol, the platform, the direction (INFLOW or OUTFLOW), and the amount with its fiat value. The prompt is fully self-contained, so you paste it into the Claude chat as it is.